# The Get Current Organization endpoint in the Claude API

The Claude API has an endpoint that describes the organization associated with the API key used to make the request. It is named Get Current Organization, and its method and path are:

```
GET /v1/organizations/me
```

The last segment of the path is the literal word `me`. It is not a placeholder that the caller replaces with an identifier. The endpoint takes no organization ID in its path, because the authenticated key determines which organization is described. A program can therefore send the request before it knows anything about the organization, and learn the organization's ID from the answer.

Get Current Organization belongs to the beta part of the Claude API reference, and the object that it returns is called `BetaOrganization`. The reference example of a successful response, with HTTP status 200, is this JSON body:

```json
{
  "id": "12345678-1234-5678-1234-567812345678",
  "name": "Organization Name",
  "type": "organization"
}
```

Three fields appear in that example. The `id` field carries the organization's identifier, shown here as `12345678-1234-5678-1234-567812345678`. The `name` field carries the organization's name, shown as `Organization Name`. The `type` field has the value `organization`. The identifier and name in the example are sample values, and a real call returns information about the organization that the caller's own key is associated with.